A news publisher is launching a headline-suggestion tool and wants its Claude API usage kept apart from an existing archive-search project, with one bill for both. A workspace on Claude Platform does this: it separates projects inside an organization while keeping billing centralized.

An organization admin, the only role that can create workspaces, does the following in the Claude Console:

1. Go to the Workspaces page at `platform.claude.com/settings/workspaces`.
2. Click **Create workspace**, which opens `platform.claude.com/settings/workspaces/new`.
3. Enter a name, such as "Headlines", and select a color for visual identification.
4. Click **Create workspace** to finalize.

The button label appears twice. The first click opens the creation page, and the second one completes the creation after the name and color are set.